Because a worker in self-hosted Claude Managed Agents gives the agent a shell with the worker's own permissions, where it runs matters. A manually started worker belongs in a throwaway VM or container with nothing worth protecting inside. Two deployment methods handle the separation for you, giving every session's worker a dedicated container or pod: the Docker Compose stack and the Helm chart named `cma-sandboxes`.